# Reading a client log from a Claude Managed Agents run

The log below comes from an imaginary client that asked an agent to produce a release summary. In Claude Managed Agents, one run of an agent is a session, and the client follows it through a stream of events. The log wording is the client's own, and only selected lines are shown.

```
1  session created
2  event stream opened
3  kickoff sent: user.define_outcome
4  tool-use event, evaluated_permission = ask
5  sent user.tool_confirmation
6  session.status_idle, stop_reason = requires_action  -> continue
7  session.status_idle, stop_reason is another value   -> break
8  files.list({scope_id: session.id, ...})
```

**Lines 1 to 3** show the required order. The session exists first, the stream is opened second, and the kickoff (the event that starts the work) goes out last. A log with lines 2 and 3 swapped would reveal a bug, because the stream must already be open when the kickoff is sent.

**Lines 4 and 5** are a confirmation. The client looked at `evaluated_permission` on the tool-use event. Its value, `ask`, meant that the call was paused and would proceed no further until a `user.tool_confirmation` came in.

**Lines 6 and 7** carry the same event type with opposite results. Idle status does not decide anything until `stop_reason` is read: `requires_action` keeps the loop running, and any other value ends it.

**Line 8** collects the results. Artifacts land in `/mnt/session/outputs/`, and a file listing whose `scope_id` is the session's ID returns them. The `...` stands for the call's remaining arguments.